The error `budget.max_list_cost must be greater than the session's consumed list cost` is a 400 from Claude Managed Agents, returned when an updated session budget cap is not strictly greater than what the session has already consumed at public list rates. The new cap may be higher or lower than the old one as long as it clears that total. Since consumed cost usually sits a fraction past the old cap when the session pauses, the new value should be computed from the reported `usage.list_cost` instead of the old `max_list_cost`.